**I dropped a slide deck into OneDrive a moment ago and asked Claude to summarize it, but Claude says it can't find it. Did the upload break something, or do I need to reconnect?**

The timing is the first thing to suspect. Recently uploaded documents can take time to index, and Claude's Microsoft 365 connector may not find a new file right away. Wait, then retry your request.

While you wait, confirm that the deck opens for you directly in Microsoft 365 and that it's really stored in OneDrive or SharePoint, not only on your computer. When you ask again, searching by the exact filename can help Claude locate it.